Accounts in Claude for Government can be created automatically when the agency's identity provider supports SCIM and is connected to the tenant. Making this connection is not required, but it is strongly recommended, and an administrator may continue through setup while the provider-side work is still incomplete. Anyone looking for the SCIM base URL in the tenant setup wizard will find it labeled **Tenant URL**, on the **Provisioning** step.